Long agent runs produce more tool calls than a reviewer can handle, so Claude Managed Agents (beta) can have the server check each one and then permit it, reject it or pause it for approval. While checking, the server counts the text of `user.message` events and a `user.define_outcome` description as coming from you, even when that text is an end user's words you passed along. This policy is `auto`. It does not guarantee that a human looks at anything, and `always_ask` is the policy for tools that require prior human review.